`if "skill" in str(e):` is the check that sorts Agent Skill errors from other bad requests in the Python SDK for the Claude API. It goes inside an `except anthropic.BadRequestError as e:` block around `client.messages.create(...)`. A match gets Skill-specific handling, and anything else is passed on with `raise`.

```python
client = anthropic.Anthropic()

try:
    response = client.messages.create(
        model="claude-opus-5-6",
        max_tokens=4096,
        container={
            "skills": [
                {
                    "type": "custom",
                    "skill_id": "skill_01AbCdEfGhIjKlMnOpQrStUv",
                    "version": "latest",
                }
            ]
        },
        messages=[{"role": "user", "content": "Process data"}],
        tools=[{"type": "code_execution_20250825", "name": "code_execution"}],
    )
except anthropic.BadRequestError as e:
    if "skill" in str(e):
        print(f"Skill error: {e}")
    else:
        raise
```